Using one of Anthropic's HIPAA-eligible services is the condition for one particular contract with Anthropic. Among those services are the ones that qualify for zero data retention, meaning Anthropic's arrangement for leaving inputs and outputs unstored apart from exceptions for law, misuse and harm. The contract restricted in this way is the Business Associate Agreement, abbreviated BAA, and Anthropic offers it to no customers other than users of HIPAA-eligible services.